**How can my code tell where one command's output stops when every command goes through the same shell? This is for Claude's bash tool, in Python.**

Print a marker after each command. A persistent session for the bash tool means starting one long-lived bash process and running all commands inside it. Waiting for end-of-file fails there, since a pipe to a live process never reports it. Instead, generate a sentinel (a unique string per call), have the shell echo it after the command, and read stdout until it shows up. Here `self.process` is the bash subprocess with piped stdin and stdout in text mode:

```python
def execute_command(self, command):
    sentinel = f"__CLAUDE_BASH_DONE_{uuid.uuid4().hex}__"
    self.process.stdin.write(f"{command}\necho {sentinel}\n")
    self.process.stdin.flush()

    output = []
    for line in self.process.stdout:
        if sentinel in line:
            break
        output.append(line)
    return "".join(output)
```

A command that hangs never reaches its sentinel, so add a timeout too.